Choosing a software vendor is left to the business owner in Anthropic's small-business plugin, which calls whatever the owner's tool set contains and never picks a vendor on their behalf. That principle covers onboarding flows, commands, reference files and all skills alike. It is written down as the connector-neutrality rule, in `shared/connector-neutrality.md` within the small-business folder of the anthropics/knowledge-work-plugins repository, where it is described as Anthropic's positioning for the plugin rather than a house preference.